Once a fallback model has taken over a Claude conversation after a refusal, later turns can go straight to it and bypass the model that declined. Client-side fallback (beta SDK middleware) does this with a state object that remembers the takeover. Each conversation gets its own, and every request includes it. Python imports it from `anthropic` as `BetaFallbackState`.

```python
from anthropic import Anthropic, BetaFallbackState, BetaRefusalFallbackMiddleware

client = Anthropic(
    middleware=[BetaRefusalFallbackMiddleware([{"model": "claude-opus-4-8"}])],
)
state = BetaFallbackState()  # one per conversation

with state:  # wrap every request of that conversation
    response = client.beta.messages.create(
        model="claude-opus-5-5",
        max_tokens=1024,
        messages=[{"role": "user", "content": "How do I prevent buffer overflows in C?"}],
    )
```